An indie game developer has a handful of TypeScript functions that edit level data. She wants Claude to call them, but she would prefer not to run a separate server program for the purpose.

The TypeScript Agent SDK supports in-process MCP servers, which are configured by `McpSdkServerConfigWithInstance`. She defines tools with `tool()` and passes them to `createSdkMcpServer()`, whose return value is this configuration:

```typescript
type McpSdkServerConfigWithInstance = {
  type: "sdk";
  name: string;
  timeout?: number;
  tools?: McpServerToolPolicy[];
  instance: McpServer;
};
```

`type: "sdk"`, `name` and `instance` (an `McpServer`) are required, and `timeout` is optional. The `tools` list is something she adds herself: its `McpServerToolPolicy` entries each name a tool and set the permission policy for calls to it. That list requires Agent SDK v0.3.301 or later and Claude Code v2.1.301 or later; an older Claude Code executable ignores it.